Sending a message is enough to bring an archived conversation back into the session list in VS Code. Claude Code 2.1.336 introduced this in its VS Code extension, where it applies to local sessions that were archived: once the user writes in such a session, it appears in the list again.